**`text` or `partial_json`: which field holds a streamed update**

In a streamed Claude API response, a new piece of text shows up in a field named `text`, while a new piece of JSON input shows up in a field named `partial_json`. The first field belongs to a text delta and the second to an input JSON delta. These are the two kinds of content block delta as listed in the evaluation set of the Claude Cookbook's retrieval augmented generation (RAG) guide, published July 2, 2024.